A prompt as short as "fix the failing tests" names no tools, yet Claude Code can turn it into a chain of actions. One possible sequence begins with a run of the test suite and a look at the error output, moves on to finding and reading the relevant source files, and ends with edits and a second test run as verification. Claude picks each tool itself from the prompt and from its findings so far, which is the agentic loop in action.